**A custom tool call arrives already cleared**

Your application executes the custom tools of a Claude Managed Agents agent, which means a call must reach it even after the server has found that call safe. It arrives marked `allow`. Built-in and MCP tools take another route: a call that the server considers safe simply executes, without coming to the client for approval, the same way it would under the automatic `always_allow` policy. Both routes are the "runs" outcome of the `auto` permission policy.